Beta headers on the Claude API give a developer access to experimental features and new model capabilities before those become part of the standard API. One example is `managed-agents-2026-04-01`. It is the header required for async tools in Claude Managed Agents, a beta feature with which the agent keeps working and responds to messages while its tool calls run.